A dedicated waiting tool complements a subagent-starting tool that returns immediately. In a coding agent where Claude Fable 5.1 is the lead and delegates to subagents, this second tool is what the lead calls to wait for a subagent's result. It is separate from the tool that starts the subagent, so the lead can either continue with other work or wait, rather than being stopped at every delegation.